To keep a session token out of a Claude Managed Agents sandbox, run the token exchange in your own application and put the token it returns into the vault. Letting sandbox code do the exchange with a vaulted secret, as in an OAuth client-credentials grant, brings the token back in readable form. The reason is that substitution for `environment_variable` vault credentials works in the outbound direction only.